LZ Virtual Mail connects Claude with LegalZoom Virtual Mail, the service that digitizes business and personal postal mail. Besides finding and reading mail, its Claude Marketplace listing describes three further activities. Users can organize their mail with folders and tags, review mailbox status and alerts, and check the progress of mail-handling requests. An account with LegalZoom Virtual Mail is required, and some features depend on factors such as plan and verification status.